This Claude API error message reports an effort level that is too high for a request with thinking off:

```text
output_config.effort '{level}' is not supported when thinking is disabled on this model. Use effort 'high' or below, or enable thinking.
```

It arrives as a 400 `invalid_request_error` when a request to Claude Opus 5, Claude Sonnet 5.5 or Claude Haiku 5.5 has `xhigh` or `max` effort and thinking turned off. There are two fixes. Lower `output_config.effort` to `high`, or use adaptive thinking, which is what the message means by "enable thinking".